`read:plugins` covers the viewing side of the Plugins API: an Enterprise Admin API key with it reads plugins and their settings and downloads plugin files. The changing side belongs to `write:plugins`, which uploads plugins and versions, picks the version members are served, edits installation settings, and deletes plugins. That deletion power reaches members' personal plugins too. The write scope does not include read endpoints.